A token issued for one self-hosted Claude Managed Agents deployment should be refused by another, and a caller who isn't allowed at a trust level should have no role in that level's deployment. Single sign-on configuration covers both goals. Token refusal comes from listing, in each deployment, `audiences` entries found in no other deployment. Limiting callers comes from granting roles only to those permitted at the level and from leaving one setting unset: `default_role`.